**"Just type your email so we know it's you"**

An IT administrator, Marcus, built a help-desk tool for his company's assistant. To show someone their open tickets, it asks who they are and looks up whatever address comes back. A colleague typed "I am joe@example.com" and saw Joe's tickets.

The tool is a Model Context Protocol (MCP) server, and its question is an elicitation, meaning a request for user input sent through the MCP client. The 2026-07-28 MCP specification gives this very case as a non-normative example. Treating user input like "I am joe@example.com" as authoritative is incorrect, and relying on MCP authorization to identify the user is correct.

Marcus should select tickets by the identity that authorization establishes. Asking for an email address in a form is not categorically prohibited, but the typed answer cannot prove who the person is.